**Keeping one lost refresh from becoming many**

To avoid losing more customer connections after a refresh is lost, test with a single customer while everyone else's refreshes are on pause. New tokens from that test are the signal to restart the others. An `invalid_grant` calls for picking a different customer to test, and any other outcome leaves the pause in force while you follow the rule for that error. Linked billing in the Claude Platform OAuth beta uses this procedure when a timeout, `5xx`, or dropped connection ended a customer's refreshes, since `auth.claude.com` itself may be faulty.